# What the Admin API's List Tunnels endpoint returns

`GET /v1/organizations/tunnels` is the List Tunnels endpoint of the Anthropic Admin API, a beta endpoint that reports an organization's MCP tunnels. It is deprecated in favor of `/v1/tunnels` on the Claude API and will be removed after a migration window, so the behavior below matters mainly to existing integrations.

**Scope and order.** With no filter, the results span the caller's whole organization. They are sorted by creation time, and the most recently created tunnel comes first.

**Two filters.** Both are optional query parameters. The first, `workspace_id`, narrows the list: it takes a Workspace ID, which begins with `wrkspc_`, and returns only the tunnels in that Workspace. Leaving it out covers all Workspaces. The second, `include_archived`, widens the list: it is a boolean that defaults to `false`, so archived tunnels stay out of the results until it is set to true.

**The response body.** There are two top-level fields. `data` is an array of `BetaOrganizationTunnel` objects, and `next_page` is either a string cursor for the following page or `null`.

**A tunnel object.** The sample tunnel in Anthropic's example response carries seven fields:

- `id`, such as `tnl_01Hx9Kp2RtQvMn3sWbYdLcF8`
- `display_name`, such as `Production`
- `domain`, such as `a1b2c3d4.tunnel.anthropic.com`
- `type`, with the value `"tunnel"`
- `workspace_id`, such as `wrkspc_01AbCdEfGhJkLmNpQrStUvWx`
- `created_at`, a timestamp such as `2024-10-30T23:58:27.427722Z`
- `archived_at`, shown as the timestamp `2024-11-01T23:59:27.427722Z`